Say a weekly job runs `docker compose run --rm setup renew-cert --output=dir:/data` for an MCP tunnel on Claude Platform (research preview), installed on Docker Compose with programmatic access. You want the job to leave the server certificate alone when it still has plenty of life, for instance 60 days. One added flag makes the command do nothing whenever over 30 days of validity are left, so a fixed schedule is safe. That flag is `--renew-before=720h`.